Managing who belongs to a Zoom group, and who administers it, draws on six scopes that each end in `:admin` or `:master`, according to the granular OAuth scopes reference of the Zoom plugin for Claude in anthropics/knowledge-work-plugins. Listing group admins uses `group:read:administrator`, and deleting a group admin uses `group:delete:administrator`. For ordinary membership, adding members uses `group:write:member`, listing them `group:read:list_members`, updating one `group:update:member` and deleting one `group:delete:member`.